# Support reply: "Why won't my Bedrock agent start a workflow run?"

**The ticket.** A developer has a Claude Managed Agents (beta) agent on Amazon Bedrock with three helper agents. It must apply the same tagging step to several hundred product listings, and the developer wants it to use dynamic workflows.

**The reply.**

Your job is a good match for the feature. Repeating one step across many items is a typical use, along with reviewing hundreds of documents and cross-checking many sources. With dynamic workflows, the agent writes a program that runs many agents in phases, and when the pieces exceed what a roster of helpers can run at once, the run completes them without batching.

The obstacle is the platform. The `multiagent` field comes in two types, and Amazon Bedrock accepts only the older one:

```json
{"type": "coordinator", "agents": [...]}
```

A `coordinator` hands work to the agents in its list and has no ability to start workflow runs, so no setting on Bedrock will produce one. Advisor models are also unavailable there. On Bedrock, plan for the listed helpers to do the work.

Outside Bedrock, the type to use is `multiagent_20261001`, which requires the `managed-agents-2026-04-01` beta header:

```json
{"type": "multiagent_20261001", "workflows": {"type": "enabled"}}
```

For an agent like yours, which uses other agents, turning workflows on is the recommended setting wherever that type is accepted. You would leave them off only if you decided against workflows or needed to hold the agent's cost down. Keep in mind that every agent in a run uses tokens, so create those sessions with a budget.